**Q: New to Claude Code here. If I quit while a background command is still going, does it get stopped or does it hang around?**

A: From Claude Code 2.1.300, it gets stopped. On exit, background commands are asked to stop, and any that are still running 1.5 seconds after that request are force-killed. Earlier versions had a gap: in fullscreen mode, background commands could be left running after you exited. In practice, a background command has 1.5 seconds to end on its own once it has been asked to stop, and after that Claude Code ends it forcibly.